**Why a fraud check can reach more customers than a coding assistant under EFS**

With Enterprise Frontier Safeguards (EFS) on Claude Platform, a coding assistant may serve only eligible end customers, meaning your own customers who meet EFS eligibility, while a fraud check may serve others too. End customers of the coding assistant decide what Claude is used for. In the fraud check, your product decides. That gap puts the first in the promptable class and the second in the non-promptable class. Each class has its own requirements for EFS, and the classification also sets how many user profiles you need. On cloud platforms, including Claude Platform on AWS, consult those requirements first.